**Choosing a parallel approach in Claude Code**

Subagents, agent view, agent teams, and dynamic workflows in Claude Code are told apart first by who coordinates. With subagents, Claude delegates and collects results inside one conversation. With agent view (research preview), you hand off independent tasks and check back later. With agent teams (experimental, disabled by default), Claude plans, assigns, and supervises a group. With dynamic workflows, a script holds the plan. Two more questions complete the choice: whether the workers need to talk to each other, and whether the tasks touch the same files.